A founder who runs the entire backend of his scheduling app alone has never found time to configure alerts. He usually hears about a failure when a customer writes in, and he wonders whether a tool could notice trouble on its own and explain the cause.

Sazabi, an AI-native observability and security platform in the Claude marketplace, describes itself as working this way. Its listing says that Sazabi ingests logs and traces from across a user's stack, then detects bugs, outages and unusual activity automatically, with no monitors to set up. Detection is followed by investigation: the listing states that Sazabi examines what it finds in order to reach the root cause. For the founder, the relevant claim is that he would not have to define monitors himself before problems get flagged.